A data scientist new to blockchain work is asked how many people "use" a particular protocol. He finds several candidate places to look and cannot tell which one matches what his manager means by the question.

The Allium plugin for Claude handles this step with its data-matching component. Allium's listing in the Claude marketplace says data-matching matches an analytical question to the right Allium table, metric, dashboard or realtime endpoint. The description marks it as "Required when selecting a new data source for a query or analysis", and the first steps it names are defining the intended meaning and comparing. Because he is choosing a data source for a new analysis, data-matching applies before any query is written, starting with pinning down what "use" is supposed to mean.